The head of security at a logistics firm has plenty of data about where the company is exposed, but the reports pile up and little happens between review meetings. He wants something that keeps acting on those findings around the clock. Tenable Hexa AI, the agentic AI engine of the Tenable One Exposure Management Platform, is aimed at that gap. Its Claude Marketplace listing says the product orchestrates an autonomous fleet of AI agents to deliver an always-on defense and drive operational ROI (return on investment). The listing sums up the purpose as automating complex security workflows and transforming exposure intelligence into continuous action. In his terms, that means a group of agents working together on the findings continuously. These are the listing's own claims about the product, which is powered by Claude.